**Q: I'm new to all this and putting together notes for my team. What does Anthropic actually claim that Research and the Google Workspace integration change about Claude?**

Anthropic's claim is about Claude's role and its speed. The page for its on-demand webinar "Claude for Work: Unlocking the power of Claude with research and the Google Workspace integration" says that viewers will see how Claude "transforms from a helpful assistant to a powerful collaborator that delivers insights in minutes." That wording is Anthropic's own description, so attribute it to the company in your notes. The concrete capability the page describes alongside it is that Claude can search a user's Google mail, calendar, documents and the web to deliver comprehensive, well-cited answers.